**Do all Claude models take the same effort levels?**

*I'm building a settings menu for reasoning effort and was going to hard-code low, medium and high.*

Build it from the API instead, since support is reported model by model and there are five levels. In the Claude API's beta Models API (`GET /v1/models`), `capabilities.effort` has a `supported` boolean that says whether the model supports effort (reasoning_effort) at all. It also has one entry per level: `low`, `medium`, `high`, `xhigh` and `max`. Each of those entries carries its own `supported` boolean.

For the menu, check `capabilities.effort.supported` first, then show only the levels whose `supported` value is true for the selected model. The `xhigh` entry can be `null`, so test for that before reading its `supported` value.